**Why a valid-looking JWT is not yet a valid grant**

A JSON Web Token can be well formed and still have been made by someone else, for another purpose, for another recipient, or for another moment. The workload authorization grant, which Anthropic presents for agents in Claude Managed Agents (beta, by request), is a short-lived JWT identifying an agent and its organization, and its format is based on the Workload Authorization Grant draft specification. Several of its required checks correspond to those four doubts.

*Who made it?* The `iss` claim must exactly equal a customer issuer that the server stored earlier, meaning the Anthropic URL for the organization running the agents. The signature is then verified with that issuer's key, selected by `kid`. The verifier does not let the token choose its own algorithm: the grant's `alg` must equal the key's `alg`, which is `ES256` at present, and `none` and HMAC algorithms are never acceptable.

*What kind of token is it?* The `typ` header must read `oauth-wag+jwt`.

*Who is it for?* The `aud` claim holds a second, different issuer URL, the one identifying the authorization server itself. A plain string passes, and so does `["https://auth.example.com"]` for a server with that issuer. An array with any further entry fails.

*Is it valid now?* The current time must be between `nbf` and `exp`. Checking `iat`, the signing time, is up to the server, and a server that does so should allow a few seconds of clock skew.

These checks establish that the grant is authentic and current. The resource, account, caller, scope and replay checks must still pass before a token is issued.